If a label from a Claude Managed Agents (beta) dynamic workflow stops at character 64, or a longer piece of descriptive text stops at character 256, server-side truncation is a likely cause. The server shortens text that goes past those lengths, and a developer can't change them. The 64-character cut applies to the names of workflow runs and their phases, and the 256-character cut applies to descriptions.